Every dependency in a municipal bus-timetable service is declared as XML for Maven. The maintainer wants Claude to rewrite terse disruption codes as sentences that riders understand, but the only install snippet a colleague sent over was a one-line Gradle string that Maven can't use.

The Anthropic Java SDK, the library that gives Java applications access to the Claude API, installs through Maven too. The Gradle string `com.anthropic:anthropic-java:3.27.0` splits into three elements: the group `com.anthropic`, the artifact `anthropic-java` and the version `3.27.0`.

```xml
<dependency>
    <groupId>com.anthropic</groupId>
    <artifactId>anthropic-java</artifactId>
    <version>3.27.0</version>
</dependency>
```

With this entry in place, the service can create a client through `AnthropicOkHttpClient` and send requests to Claude. The library requires Java 8 or later. Any add-on artifact declared afterwards should carry the same version number as this one.